**Recovering saved notes after compaction**

Compaction on the Claude API trades verbatim detail for a summary, so specifics can be lost. In the Claude Cookbook run that combined clearing, compaction and memory (March 20, 2026), the research agent had notes to fall back on. Its first action at turn 1 was to look at `/memories`; at turn 3 it wrote up the first batch of reads; at turn 6, just after compaction, it read those notes back, about 2,370 tokens' worth. The file was `/memories/batch1_notes.md`, written and reread through the memory tool.